**Review order for a sales deck built by Claude**

The check on a deck that Claude built from CRM data has three steps, done in order. Start with the pull date in each footer, meaning the day the report was retrieved, because pipeline numbers change from day to day. If deals have changed since then, ask Claude to pull the report again. Second, compare the totals, stages and risk flags with your CRM and with your own view of each deal. Third, read anything bound for a customer and remove internal numbers such as pipeline coverage or deal size.